A freelance developer named Tomasz has a pile of files for a client's Claude Code plugin and can't decide which belong inside the hidden folder and which belong at the top level.

The sample plugin enterprise-devops shows one answer. It appears in the advanced example of the plugin-structure skill, part of the plugin-dev plugin in Anthropic's anthropics/claude-plugins-official repository. In that sample, the hidden `.claude-plugin/` folder holds a single file, the manifest that describes the plugin, at `.claude-plugin/plugin.json`.

Everything else lives at the plugin root, the top-level `enterprise-devops/` directory. That includes seven directories: `commands/`, `agents/`, `skills/`, `hooks/`, `servers/`, `lib/` and `config/`. The MCP server configuration file, `.mcp.json`, also sits at the root. To follow the sample, Tomasz leaves only `plugin.json` in `.claude-plugin/` and moves his component folders up beside it.